Cataloging bottles for a wine club, an agent on `claude-opus-5` visits a page titled `The "Old Vine" Reserve`. A careful developer adds backslashes before the quotes, and the model ends up reading a title cluttered with extra slashes.

That is double escaping. In the Claude API's browser use tool (`browser_toolset_20260801`), the API itself escapes double quotes and backslashes in tab titles when it renders the `browser_state` tab report into text. The title should be passed as the page gave it, with no escaping beyond normal JSON encoding. A download entry's `url`, `path`, and `error` get the same quoting and escaping.

Escaping does not make the content trustworthy. Titles and those download fields all become text Claude reads, so they count as untrusted input, and cutting short or discarding a suspicious title remains worthwhile. Tab URLs differ: they render verbatim and need sanitizing.